A research team lead has a written checklist for what makes a good market report, and she wonders whether her agent could check its own draft against it. Before committing to a platform, she also wants to know what else comes included.

Claude Managed Agents, Anthropic's suite of composable APIs for building and deploying production-grade agents, has a capability called outcomes, which lets an agent grade its own work against a rubric. Her checklist is the kind of rubric involved.

Anthropic lists three other additional capabilities alongside outcomes: multiagent orchestration, permission policies, and webhooks. These come on top of features such as credential Vaults, persistent sessions, self-hosted sandboxes, and MCP tunnels.